Two engineers at a recycling company disagree about one log line. It reads `at capacity`, and it turned up while they checked the link from Claude to their collection-route MCP server. One wants to open an incident, and the other thinks it's history.

For a Claude Enterprise MCP tunnel, an `at capacity` line in the tunnel client's log normally leads to the troubleshooting for "The tunnel is at capacity". The one exception is an older line from a Helm pod that shows `2/2`. On Helm, they check the pods:

```bash
kubectl -n mcp-tunnel get pods -l app.kubernetes.io/component=gateway
```

If the line is older and its pod shows `2/2` under `READY`, the capacity troubleshooting isn't needed. The exception covers Helm pods only, so on Docker Compose they would follow it. Research preview tunnels need release 3.0.0 or later.